Model support for Resumable Messages, the beta feature that resumes a paused Claude turn, spans fourteen IDs in five families:

- Opus: `claude-opus-4-8`, `claude-opus-5`, `claude-opus-5-5`, `claude-opus-5-6`
- Sonnet: `claude-sonnet-5`, `claude-sonnet-5-5`, `claude-sonnet-5-6`
- Haiku: `claude-haiku-5-5`
- Fable: `claude-fable-5`, `claude-fable-5-1`, `claude-fable-5-2`
- Mythos: `claude-mythos-5`, `claude-mythos-5-1`, `claude-mythos-5-2`